**Applying a new policy to an existing Claude CMEK key**

After writing a key policy that limits a customer-managed encryption key (CMEK) to specific Claude Platform workspaces, you apply it to the existing key by overwriting the policy JSON. The overwrite happens after clicking **Edit** and is completed with **Save changes**. When **Switch to policy view** appears, select it before editing. To reach these controls, open the key at https://console.aws.amazon.com/kms, the AWS KMS console, and go to its **Key policy** tab.